**"We never train on your data" (EFS guarantee)**

"We never train on your data" is one of the guarantees that Anthropic states for Enterprise Frontier Safeguards (EFS). Anthropic says that inputs and outputs are used only for automated safety monitoring, its layer that looks for patterns of misuse across many requests, and never for model or classifier training. Like the other EFS guarantees, it applies once EFS is live with the customer's own bucket.